An escape-room booking company has never run its own login servers, because an outside provider hosts them. The founder assumes this rules out letting players register with Claude when they add the company's connector.

Hosting isn't what sign-up from a connector checks. A vendor may host the authorization endpoint and the login page, as long as the developer controls both. That control gets used: the authorization endpoint has to act on `idp_hint=claude`, the parameter that asks it to sign the person in with Claude and skip the login form, and the login page needs a Claude sign-in button.

The company also needs a homepage on a domain that it can prove it controls. Signing in with Claude is a Beta Service, so endpoints, parameters and behavior can change, and it might not be suitable for production use.